**Q: The knowledge-wiki quickstart has several document sets. If I want the demo questions to make sense, I should stick with the default one, correct? What's in it?**

Correct. The quickstart in anthropics/claude-quickstarts calls its document sets tiers, and the default tier is `core`. Both the demo questions and the measured comparison are written for `core`, and it is the only tier with a recorded run.

The `core` corpus consists of 8 filings: annual reports, proxies, a 10-Q and the deal's 8-Ks. Together they come to about 2.8 MB of text. The worked example is M&A due diligence. You fetch the tier with:

```bash
python3 fetch_data_room.py --tier=core
```

Afterwards `data_room/docs/` should contain 8 `.txt` files, one per filing.